**Credential scoping for production workers on a self-hosted Claude Managed Agents server**

A self-hosted Claude Managed Agents server hands an agent's tool calls to workers, the processes that execute them. A single `ant beta:worker poll` process that serves every session is acceptable only as a local experiment. In production, each session gets a container of its own, and `ant beta:worker run` runs inside it. The layout follows the spawn-script setup used for self-hosted sandboxes, with three adjustments: the environment key, the work item's secret, and the server address.

The first two adjustments concern how far a credential reaches. The environment key, held in `ANTHROPIC_ENVIRONMENT_KEY`, is accepted by the server for every session in the environment. A container serves a single session, so the key stays out of it. The container receives the work item's secret instead, which the server honors for that one session and no other.

Delivery of the secret also changes. Where the self-hosted sandbox setup sets `ANTHROPIC_WORK_SECRET`, a worker for a self-hosted server reads the secret from a file. Only the container's user may be able to read that file, and `ANTHROPIC_WORK_SECRET_FILE` holds its path. One way to arrange this is to pipe the secret to the container's standard input and let the container write the file before launching the worker.

The third adjustment is networking. `ANTHROPIC_BASE_URL` has to name an address that is reachable from inside the container. The quickstart stack's `http://127.0.0.1:8400` works in a terminal on the machine that runs the stack, but it does not qualify for a session container.